Claude Code's bundled Skills include the Claude API skill, an open-source Agent Skill that ships with the product among its built-in commands and Skills. What Claude Code leaves out are Anthropic's pre-built document Skills for PowerPoint, Excel, Word and PDF, which are offered on the Claude API and claude.ai. You can still add custom Skills to Claude Code as directories containing `SKILL.md`.